**`ant beta:worker run` as a sandbox image entrypoint**

`ant beta:worker run` is the entrypoint of a sandbox image for the spawn script setup of Claude Managed Agents (beta), where your script launches one sandbox per session. At startup the sandbox takes session details from environment variables, handles that session, and exits. The base image has to include `/bin/bash`. During the build, `curl` serves only to download `ant`.

```dockerfile
FROM your-base-image
ARG ANT_VERSION=2.24.0
ARG TARGETARCH
RUN ARCH=$([ "$TARGETARCH" = "arm64" ] && echo arm64 || echo amd64) && \
    curl -fsSL "https://github.com/anthropics/anthropic-cli/releases/download/v${ANT_VERSION}/ant_${ANT_VERSION}_linux_${ARCH}.tar.gz" \
    | tar -xz -C /usr/local/bin ant
WORKDIR /workspace
VOLUME /workspace
ENTRYPOINT ["ant", "beta:worker", "run"]
```